# Zero, null, and absent: three different signals in Claude Enterprise Analytics API responses

An empty-looking value in the Claude Enterprise Analytics API can take three forms, and each says something distinct.

**Zero means no usage.** Per-product metric objects, such as the Office Agent or Cowork metrics on a user-activity record, are on every record. When an organization has not used a product, the object is still there and its counts are zero. It is not replaced by `null`.

**Absent means not offered.** One product departs from that rule. Chat and Cowork unified brings Cowork's features into claude.ai chat, and most of its activity carries the product value `chat_cowork_unified` instead of `chat` or `cowork`. Its numbers sit in `chat_cowork_unified_metrics` within user activity and within skill, connector, and plugin usage. A deployment that does not offer the feature returns responses without these fields.

**Null inside a metric object means not available.** Filtering user activity by project, which works with classic project IDs only (a `chan_` ID gets a 400 error), turns `distinct_skills_used_count` in `chat_metrics` into `null`. Recording it as zero would wrongly state that no skills were used. The same filter counts a day's project activity in one place: `chat_cowork_unified_metrics.chat` if the user sent a chat message in Chat and Cowork unified that day, and `chat_metrics` otherwise.

**Null on a project row has specific causes.** `/v1/organizations/analytics/projects` reports the new projects experience, with `chan_` IDs and `distinct_session_count` in place of `distinct_conversation_count`. Its `project_status` is `active` or `archived`, or `null` for a deleted project. Its `project_name` is `null` for private, deleted, and unnamed projects, so a missing name beside an `active` status indicates a private or unnamed project.